**Privilege Marking in the Board-Minutes Skill**

Anthropic's corporate-legal plugin, published in the GitHub repository anthropics/claude-for-legal, contains a skill named board-minutes that drafts board and committee meeting minutes in a company's house format. Step 5 of the skill governs its output. Claude is told to produce the complete draft of the minutes and then to place a review checklist after it, listing points to verify before the minutes are circulated.

These parts of the output are marked differently. In the skill's words, the minutes "are a corporate record, not privileged." For that reason Claude is instructed to leave the work-product header, the label that marks material as work product, off the minutes as circulated.

The drafting notes, the placeholder flags and the review checklist fall on the other side of the line. The skill classes all three as work product and has Claude put the header in front of them. Its wording is not fixed in the skill. It is taken from the `## Outputs` section of the plugin's configuration file, `~/.claude/plugins/config/claude-for-legal/corporate-legal/CLAUDE.md`, and it varies with the user's role, which the same file records under `## Who's using this`. The skill shows the slot this way:

```
[WORK-PRODUCT HEADER — per plugin config ## Outputs — differs by role; see `## Who's using this`]
```

Placeholder flags have a specific job. A placeholder is stand-in text for content that has not yet been supplied. Wherever a section still holds one, Claude is to flag it, because that section needs the attorney's input before the minutes are accurate.